**I thought approving an increase request through the Claude API just marked it as done, and I'd still have to raise the person's limit in a second call. Is that right?**

No second call is needed. The Approve Spend Limit Increase Request endpoint (`POST /v1/organizations/spend_limit_increase_requests/{spend_limit_increase_request_id}/approve`) does two things when it is called on a pending request. It writes a per-user spend limit for the member who submitted the request, set to the `amount` you send in the body, and it moves the request's status to `approved`. A spend limit is a cap on metered spend for one scope and period, and the one written here applies to that requester. The value in `amount` becomes the member's new limit, so send the total you want them to have.